Watch the inbox of whoever clicked publish: that person is the one Anthropic usually emails with the outcome for a Sign in with Claude OAuth app (beta). Until the decision arrives, people on the test user list can go on signing in as before. Immediate approval is possible, but when it doesn't happen, the app waits under the status **In review**.